**Q: Which endpoint creates a Managed Agents deployment?**

Send a `POST` request to `/v1/deployments`. This is the Create Deployment endpoint of Managed Agents, which is in beta on the Claude API. It accepts three headers, and each one is optional: `anthropic-version`, `anthropic-beta` and `anthropic-workspace-id`.

The deployment that you get back ties together an agent, an environment and a list of initial events. Those settings apply to the sessions created from the deployment: the environment defines each session's container configuration, and the initial events are sent to each session immediately after it is created.

```
POST /v1/deployments
```